**Q: My instinct was to pass OAuth scopes as a `[]string` when saving an MCP credential to a Managed Agents vault. Is that the Go type?**

No, the scopes go in a single space-separated string wrapped with `anthropic.String`. For a new MCP OAuth credential in a Claude Managed Agents vault (beta), the refresh settings live in `anthropic.BetaManagedAgentsMCPOAuthRefreshParams`. There, `TokenEndpoint`, `ClientID` and `RefreshToken` are plain strings, and `Scope` is the wrapped one:

```go
refresh := anthropic.BetaManagedAgentsMCPOAuthRefreshParams{
    TokenEndpoint: "https://slack.com/api/oauth.v2.access",
    ClientID:      "1234567890.0987654321",
    Scope:         anthropic.String("channels:read chat:write"),
    RefreshToken:  "xoxe-1-...",
    // TokenEndpointAuth: ...
}
```

This Slack example lists two scopes, `channels:read` and `chat:write`. Assign the value to the `Refresh` field of `anthropic.BetaManagedAgentsMCPOAuthCreateParams`.